# Annotated request: five fields to check when Claude Fable 5.2 replaces Claude Opus 5

Claude Fable 5.2 uses the same Messages API and tool use patterns as Claude Opus 5, so most of a request body stays as it is. This fragment shows settings that Claude Opus 5 accepts at effort `high` or lower:

```json
{
  "model": "claude-opus-5",
  "thinking": {"type": "disabled"},
  "tool_choice": {"type": "any"},
  "speed": "fast"
}
```

The version for Claude Fable 5.2 on the Claude API is shorter:

```json
{
  "model": "claude-fable-5-2",
  "tool_choice": {"type": "auto"},
  "speed": "fast"
}
```

**`model`.** The ID becomes `claude-fable-5-2`, for primary traffic and for any fallback path that you point at the new model.

**`thinking`.** The field is deleted. Claude Fable 5.2 always runs adaptive thinking, in which the model decides when and how much to reason, and `{"type": "disabled"}` draws a 400 error whatever the effort level. Lower effort is the way to spend fewer tokens. Recheck `max_tokens`, since reasoning and answer text both count against it. Parsing changes too: `thinking` blocks lead the response, so `content[0].text` should give way to a lookup by block `type`.

**`tool_choice`.** Claude Opus 5 can be forced to call a tool with `any` or `tool`. Claude Fable 5.2 returns a 400 error for either value, so send `auto` and state the requirement in an explicit instruction.

**`speed`.** Fast mode keeps `speed: "fast"`. Claude Opus 5 offers it in research preview behind the `fast-mode-2026-02-01` beta header. Messages API requests to Claude Fable 5.2 on the Claude API need no such header, and leaving it in does no harm.

**`tools`.** If the list declares `computer_20251124`, Claude Fable 5.2 rejects it with a 400 error on all platforms but Amazon Bedrock. Outside Bedrock, declare `computer_toolset_20260801` and update the agent loop for it.